**Q: We run QuickBooks with Anthropic's small-business plugin. My understanding is that `ap-processor` creates the purchase orders once inventory-planner picks the quantities. Is that the split?**

No. The inventory-planner skill owns the approved purchase order (PO) document, and `ap-processor` reads POs but does not create them. With QuickBooks or NetSuite connected, inventory-planner hands the `ap-processor` skill a coded memo for each PO. The memo holds the vendor, PO number, total, expected date, and the account, class and job. Its purpose is to let the bill three-way-match against a real record when it arrives.